A host that lacks `unzip` or `tar`, or that has a Node.js version below 22, rules out just one of the SDK workers for self-hosted Claude Managed Agents (beta). Python and Go workers are unaffected, as archive extraction comes from their standard libraries. The worker that depends on those two tools being on the `PATH`, and on Node.js 22 or later, is the TypeScript SDK's.